The order of decisions matters in a Zoom bot project. Starting on the bot's design while its join authority and auth model are still undefined is a common mistake, according to the partner-built Zoom plugin for Claude in Anthropic's `anthropics/knowledge-work-plugins` repository. The caution is the second of three mistakes listed in the plugin's `/build-zoom-bot` skill, its workflow for meeting bots, recorders, and real-time media.